**Q: athenaPatient MCP connector: what tools does it expose?**

The athenahealth (beta) listing on the Claude marketplace shows 13 tools for the athenaPatient MCP connector, which links Claude to a user's athenahealth medical record. Every tool name begins with `get_patient_`:

```
get_patient_allergies_and_intolerances
get_patient_care_plan
get_patient_current_health_conditions
get_patient_current_medications
get_patient_diagnostic_reports
get_patient_encounter_notes
get_patient_encounters
get_patient_goals
get_patient_info
get_patient_lab_results
get_patient_procedures
get_patient_vaccinations
get_patient_vitals_observations
```

Encounters and encounter notes are two separate tools, as are lab results and diagnostic reports. The user decides what information Claude can access and can update or revoke that permission at any time.